Get file metadata, Get chat messages, and the Activity Feed are the parts of Anthropic's Compliance API that can carry Microsoft Purview sensitivity labels, the classifications a file had at upload. Get file metadata returns them for files in chats. Get chat messages returns them on its `files` entries. In the Activity Feed, they can appear on three activities:

* `claude_file_uploaded`
* `claude_project_file_uploaded`
* `claude_project_document_uploaded`

The feature is in beta for Claude Enterprise organizations, and some of them don't get labels.